Fetching a Zoom Server-to-Server (S2S) token in JavaScript takes a form body and a Basic header. The body comes from `qs.stringify`, where `qs` is the `query-string` package:

```javascript
qs.stringify({
  grant_type: 'account_credentials',
  account_id: process.env.ZOOM_ACCOUNT_ID
})
```

The header joins the client ID and secret with a colon and base64-encodes them:

```javascript
'Authorization': `Basic ${Buffer.from(
  `${process.env.ZOOM_CLIENT_ID}:${process.env.ZOOM_CLIENT_SECRET}`
).toString('base64')}`
```

All three credentials are environment variables read through `process.env`. Both pieces are passed to `axios.post` in the S2S example from the OAuth guide of the partner-built Zoom plugin for Claude.